A platform engineer at a logistics firm runs an LLM gateway that already checks Microsoft sign-in tokens. She wants staff to open the Claude Office add-in in Excel and start typing, without pasting a secret or going through an extra service first.

The setting for this is `gateway_auth_source=entra`, passed to the `build-manifest.mjs` script in the `claude-for-msft-365-install` plugin. It suits gateways that already validate Entra JWTs, checking the `aud` (audience) and `scp` (scope) claims against their own API resource. With it set, the add-in takes the user's Entra access token and sends it directly as `Authorization: Bearer` on every gateway call. It also silently acquires a fresh token before the current one expires. She needs neither a separate `gateway_token` nor a hop through a bootstrap endpoint. Her users get zero-input single sign-on: they open the add-in and start chatting.